**Q: Our remote MCP server sometimes goes down for a couple of hours. I remember that the Agent SDK stops trying to reconnect after roughly half an hour. Is that still right?**

That figure describes older releases. Background retries used to last at most about 27 minutes after a drop. Version 0.3.327 of the Claude Agent SDK for TypeScript extended them to about a day, so a two-hour outage falls inside the new window. The change has conditions. It applied to most MCP (Model Context Protocol) servers, not all of them, and it covered servers that run on other machines and are reached by hostname over https. If your server matches that description and your app uses 0.3.327 or later, it is the kind of server that the longer retry period was made for.